**Questions and answers: will more reps fix a noisy eval?**

These answers apply to hill-climbing, the loop in which a Claude-powered app is edited, rerun against a fixed eval and edited again. A "rep" is one repeated run of the eval's cases.

*The baseline's score jumps around from rep to rep. Should I start editing anyway?*
No. While per-rep scores swing widely, an apparent win looks the same as ordinary variance. Either raise the rep count or move to a calmer slice of the eval.

*So extra reps always solve a noise problem?*
Not always. Some flows have a random generation step between the thing you tune and the score. Your prompt produces an artifact, such as a memory store, a retrieval index or a synthesized corpus, and the eval grades reads against it. Such a flow has a second noise source, the build itself, and it has to be measured before round 1.

*Why don't my confidence intervals include that noise?*
If each variant is built once and all reps read that same build, the intervals describe only how much the scoring of one fixed artifact wobbles. The build's run-to-run variation gets a single sample per variant. None of the loop's gates can see it, and it may be the bigger of the two terms.

*What works when build noise is larger than an edit could plausibly move the score?*
There are two options. Build each variant K times and compare means pooled across the builds, or move the lever closer to the score. Piling more reps onto one build reveals nothing about how builds differ.